**Q: I spent an afternoon writing the correct answer for every eval case, so obviously I paste those into the LLM judge's prompt for comparison, right?**

Claude Academy's example eval for Meridian, a fictional engineering consultancy, does the opposite. Its LLM judge, the second model that grades the free-text `top_risk` field, never sees the expected answer. It decides from the project report itself, guided by a rubric of rules for correct and incorrect answers. As a result, an answer that names the right risk in different words from yours doesn't lose credit for its phrasing. Your afternoon wasn't wasted, though. Keep each expected answer, because it's your record of the right answer when you grade a sample by hand to check the judge.